**Unsupported `web_search` or `web_fetch` in self-hosted Claude Managed Agents**

`web_search` and `web_fetch` are dropped silently when the inference provider (the service answering the server's model calls) or the model gateway's format does not support them. In self-hosted Claude Managed Agents, the agent still runs, just without that tool. Nothing reports an error, and the tool stays listed in the agent's definition, so the definition does not prove that the tool is usable. A custom tool or an MCP server can supply web access to such agents.